Claude Tag's reach starts with the Slack channel a person is writing in, so access is a question to ask channel by channel. The fastest way to learn what it can get to is to ask it directly in that channel:

```
@Claude what can you access from this channel?
```

Claude Tag puts Claude in Slack for organizations on Team and Enterprise plans, and an Owner or a Claude Tag admin configures its access for all of Slack, for one workspace, or for one channel.